A newsroom's tooling team runs on Google Cloud and is tired of maintaining its own sandbox servers for a fact-gathering agent. They want the agent's sessions hosted for them and need to know which route to Claude allows that.

Claude Managed Agents runs stateful agent sessions in managed cloud sandboxes. It is available through four routes:

- the first-party Claude API
- Amazon Bedrock
- Claude Platform on AWS
- Claude Models on Google Cloud (Anthropic managed)

For this team, the Google Cloud entry matters. The listed offering is the Anthropic managed one; Claude Models on Google Cloud (Google managed) does not appear among the four, and neither does Microsoft Foundry. The newsroom therefore picks Claude Models on Google Cloud (Anthropic managed), or calls the first-party Claude API at `https://api.anthropic.com`. On the Claude API, the Agents, Sessions, and Environments APIs behind Managed Agents are in beta.